**The `ant` CLI in the `/claude-api` skill**

The `/claude-api` skill in Claude Code was updated in version 2.1.304 for work on Claude Platform on AWS. On that platform the skill now uses the `ant` CLI, a command-line tool. It does so instead of falling back to the SDK or curl.